**I use the Code tab in Claude Desktop over SSH. If I quit the app while a session is running on my server, do my MCP tools stop working?**

They keep working if the session uses the new connection engine. Claude Desktop v2.7032.0 (2026-09-22) changed Code tab SSH sessions on that engine, which is your computer's own OpenSSH and the default on macOS and Linux, to run the MCP servers from your desktop settings under Claude Code on the remote machine. Because the servers run remotely, their tools stay available while the app is closed. Check the session's MCP list if a tool is missing: it says when a server isn't installed on the remote host, and it also says when the host already has its own.